A developer at a property management firm is building an agent to merge tenants' edits into lease documents. She has sketched separate functions for inserting clauses, striking text and accepting changes, and she wonders whether that is the right shape.

Curative, an employer health insurer, faced a similar design choice with Gwen, its agent that negotiates provider contracts, mostly on Claude Opus. Its advice is to start with one general tool. CEO Fred Turner said the team began with a set of tools, "and that doesn't work that well, because redlining is quite complex." Redlining means marking up proposed changes to a contract.

Turner described the design that replaced it: "What we found works best is that the model just has one tool, which is run Python, and it does all the redlining with a docx library." During negotiations, Gwen writes Python to merge both sides' changes into a final document.